Week 2 versus 2+ months is the comparison that Anthropic's case study gives for how soon new employees become productive at one Claude Enterprise customer. The longer period is what onboarding took before Claude, and the shorter one is what Claude enabled. The customer is Chronograph, which provides portfolio monitoring and analytics to institutional private equity investors.